Noor is building a mock server for tests of her team's self-hosted sandbox tooling, and she needs a realistic payload for a job handed to a worker. The Claude API's beta Poll for Work endpoint, `GET /v1/environments/{environment_id}/work/poll`, returns a `BetaSelfHostedWork` object, and its example 200 response gives her the shape with placeholder values:

```json
{
  "id": "id",
  "acknowledged_at": "acknowledged_at",
  "created_at": "created_at",
  "data": {
    "id": "id",
    "type": "session"
  },
  "environment_id": "environment_id",
  "latest_heartbeat_at": "latest_heartbeat_at",
  "metadata": {
    "foo": "string"
  },
  "secret": "secret",
  "started_at": "started_at",
  "state": "queued",
  "stop_requested_at": "stop_requested_at",
  "stopped_at": "stopped_at",
  "type": "work"
}
```

The top-level `type` is `"work"` and `state` is `"queued"`. The nested `data` object has its own `id` and the type `"session"`. Alongside `id`, `environment_id`, `metadata` and `secret`, the response includes `created_at`, `acknowledged_at`, `started_at`, `latest_heartbeat_at`, `stop_requested_at` and `stopped_at`. In production, the pre-built environment worker in the SDKs and CLI makes this call.